"Choose folder" and "Switch organization" are two recovery options that Claude Desktop v1.18286.0 (2026-07-02) added to the Code tab. "Choose folder" recovered a session whose working folder was missing: the conversation forked into the folder that the user picked, and the stuck session was archived. "Switch organization" appeared on the "session not found" page and let the user reopen a session link under the right organization.